When Claude Desktop on third-party (3P) requests inference and the model list from `aws-external-anthropic.<region>.api.aws`, four more hosts may be required, but only for AWS sign-in and AWS profiles. Temporary credentials come through `sts.<region>.amazonaws.com` and `sts.amazonaws.com`. IAM Identity Center sign-in uses `portal.sso.<sso-region>.amazonaws.com` and `oidc.<sso-region>.amazonaws.com`, named for the region where Identity Center is enabled, which isn't necessarily the workspace's region. These hosts belong to the Claude Platform on AWS provider.